A backend programmer reviewing a change sees that the request sent to the server when a resource is updated now differs from before, yet no offline comparison of plans could ever reveal it. She wonders what test to request. In anthropics/terraform-provider-anthropic, REVIEW.md normally has reviewers ask for a new `tools/tfcompat` check when CI's `breaking-changes` job misses a break. But the job only validates, plans and plans to destroy; it never applies, and it is blind to everything that happens while talking to the API, such as `Configure`, `Create`, `Read`, `Update`, `Delete` and `ImportState`. Where the job cannot see a class of break at all for that reason, REVIEW.md tells the reviewer to ask for a provider test instead of a `tools/tfcompat` check. She files the blocking finding and requests that test.